A collaborator hands a neuroscientist a drive of sequencing files, and she is unsure which analysis suits them. Step 2 of the nextflow-development skill, in Anthropic's Bio-Research plugin (knowledge-work-plugins repository), maps each data type to an nf-core pipeline at a pinned version. RNA-seq goes to `rnaseq` 3.22.2 for gene expression. WGS/WES goes to `sarek` 3.7.1 for variant calling. ATAC-seq goes to `atacseq` 2.1.2 for chromatin accessibility.

Since she does not know the data type, it can be auto-detected from the files:

```bash
python scripts/detect_data_type.py /path/to/data
```

Detection does not settle the choice alone. Pipeline selection is a decision point, and the skill tells Claude to confirm it with the user before proceeding. Details for each pipeline are in references/pipelines/rnaseq.md, references/pipelines/sarek.md and references/pipelines/atacseq.md.